Which bucket should an organization on Claude Models on Google Cloud (Anthropic managed) use? Either a fresh Google Cloud Storage bucket reserved for that organization only, or the bucket that the same organization already has. Creating and testing it belongs to the first part of setup, ahead of enabling the feature on a workspace. A bucket prepared this way provides customer-owned storage for Enterprise Frontier Safeguards (EFS), which is in beta.